**Unpaused sessions that have sat idle past the limit**

Sessions you unpaused after a self-hosted Claude Managed Agents restore may have been idle longer than your usual limit, and they lose `/workspace` when normal retention returns. Reset their idle time first. Make the change only once that limit has elapsed since the restore and, on some older releases, after another upgrade too. If you noted nothing, Kubernetes needs no edit because `dispatcher.retentionDays` defaults to `0`, whereas Docker Compose gets its default by deleting the `CMA_SANDBOX_WORKSPACE_KEEP` line from `.env`.